**I send every Claude response back whole, as recommended. What does that cost me in room over a forty-turn debugging chat?**

It costs context. Thinking blocks, which carry the reasoning Claude did before each answer, remain part of the conversation once you add them to `messages` on the Messages API. In later requests those earlier blocks count as input, so they take up space next to your prompts, Claude's answers and any tool results.

The feature for getting that space back is thinking block clearing. Reach for it when old reasoning is crowding a long conversation. Your own code should still send the blocks back unchanged, including the empty ones, and the blocks are required whenever you return tool results.